# Five terms for reading an EFS agreement

**Enterprise Frontier Safeguards (EFS).** This is a form of Zero Data Retention (ZDR) offered to eligible organizations that use Claude's most capable models, Claude Fable 5.2 among them. Anthropic keeps neither prompts nor responses. EFS is in beta, and an organization uses it under its agreement with Anthropic, such as the Internal use only terms, the Commercial Terms of Service, and the Service Specific Terms.

**Sealed Safety Data.** The term covers prompts, responses, and model reasoning, all encrypted in Anthropic's format. Under EFS it is written to storage that the customer owns. Owning that storage does not make the data legible: the customer's team can't read Sealed Safety Data, even in its own bucket.

**Customer-owned storage.** This is the bucket, in the customer's cloud account, that receives Sealed Safety Data. EFS cannot exist without it. A workspace that uses Anthropic-managed storage falls outside EFS, because in that arrangement Anthropic holds encrypted copies of the workspace's prompts and responses.

**Safety Case.** A Safety Case is a flagged case found by automated safety monitoring. Anthropic runs the monitoring. Under EFS, Anthropic Human Review is always off, so each case goes to people at the customer's organization and not to reviewers at Anthropic.

**Enterprise Data Controls.** These controls cover review and the encryption key on Anthropic managed, the default option. There, Safety Cases are reviewed by a small, specialized team at Anthropic or by the customer's team, and the data is encrypted with an Anthropic-managed key or the customer's key. EFS also permits either kind of key, and the customer's own key is the recommended choice.